**`Stream.peek()` with `MessageAccumulator` in the Anthropic Java SDK**

`peek(messageAccumulator::accumulate)` is how a synchronous Claude API stream feeds a `MessageAccumulator`, the Anthropic Java SDK helper that assembles streaming events into a `Message`. It goes first in the pipeline, so each event is recorded before the `flatMap` steps narrow the stream to text deltas, the increments of text to print. After the block, `message()` returns the assembled result. The example assumes an `AnthropicClient`, a `MessageCreateParams`, and JDK 25's `IO.print`.

```java
MessageAccumulator messageAccumulator = MessageAccumulator.create();

try (StreamResponse<RawMessageStreamEvent> streamResponse =
         client.messages().createStreaming(createParams)) {
    streamResponse.stream()
        .peek(messageAccumulator::accumulate)
        .flatMap(event -> event.contentBlockDelta().stream())
        .flatMap(deltaEvent -> deltaEvent.delta().text().stream())
        .forEach(textDelta -> IO.print(textDelta.text()));
}

Message message = messageAccumulator.message();
```